While adding type annotations to a TypeScript dashboard for a podcast studio, a developer needs names for the objects that come back when show-notes instruction folders for Claude are created or removed. The code uses the SDK's beta namespace on release 0.122.0.

These folders are Agent Skills. On SDK releases where `client.beta.skills` no longer sends the `skills-2025-10-02` header, TypeScript 0.122.0 and later among them, the namespace returns the same shapes as `client.skills` under beta type names:

* `BetaSkill`
* `BetaSkillVersion`
* `BetaDeletedSkill`
* `BetaDeletedSkillVersion`

The non-beta counterparts are `Skill`, `SkillVersion`, `DeletedSkill` and `DeletedSkillVersion`. A colleague porting the dashboard to the PHP SDK (0.45.0 or later) would find two names that differ in `$client->beta->skills`: the version types there are `SkillVersion` and `DeletedSkillVersion`, with no `Beta` prefix.